The top of a tear sheet from the S&P Global plugin shows the company name in bold white 18pt type (docx size 36), aligned left on a 1F3864 navy fill, with no spacing after it. That fill is the PRIMARY color, set through `ShadingType.CLEAR`. A key-value table is produced together with this banner paragraph, and both are handed back as a two-element array by the tear-sheet skill's `createHeaderBanner` function, which ends like this:

```javascript
shading: { type: ShadingType.CLEAR, color: "auto", fill: COLORS.PRIMARY },
// ...
return [banner, kvTable];
```